Before building anything larger, Ifeoma, an administrator at a biotech company on Claude Enterprise, wants to make one company-owned Plugin mandatory from her terminal and see the response.

A single curl request to the Plugins API's Set Plugin Installation Setting endpoint does it:

```bash
curl https://api.anthropic.com/v1/organizations/plugins/$PLUGIN_ID/installation_settings/$TARGET \
    -H 'Content-Type: application/json' \
    -H 'anthropic-version: 2026-10-21' \
    -H "Authorization: Bearer $ANTHROPIC_API_KEY" \
    -d '{"installation_preference": "required"}'
```

She sets `PLUGIN_ID` to the Plugin's ID, which starts with `plugin_`. `TARGET` is either an RBAC Group's ID (starting with `rbac_group_`) or the word `organization`; the latter also ends inheritance of the marketplace's default. `ANTHROPIC_API_KEY` holds an Admin API key with the `write:plugins` scope. The `anthropic-version` header is needed because the request sends no `anthropic-beta` header. Success returns a `plugin_installation_setting` object.